**Sentry's `events-stats` and `events-meta` endpoints**

`events-stats/` and `events-meta/` are two organization-level companions to Sentry's Discover query (`GET /api/0/organizations/{org}/events/`). The first returns a time series; it accepts the Discover parameters and adds `interval` and `yAxis`, a repeatable aggregate. The second counts the events that match and responds with `{"count": N}`. Both appear in the API reference of the sentry-api skill in Anthropic's claude-tag-plugins repository.

```
GET /api/0/organizations/{org}/events-stats/
GET /api/0/organizations/{org}/events-meta/
```